**`defineSlideMaster()` layouts in a structured deck**

`defineSlideMaster()` is the `pptxgenjs` call that creates a slide layout, and Anthropic's pptx skill uses one layout per slide frame: title, section divider, title only, chart + commentary, and table. Dark and light variants are added if the design alternates. Text regions are named placeholders that carry position, size, weight and `color`. Chart, image and table placeholders need a `color` as well, or prompt text and arrays of runs come out hard-coded `000000`. Footer text, the logo and `slideNumber` belong on the layout, never on a slide.